Some billing arrangements persist through a migration from Amazon Bedrock to Claude Platform on AWS, and others need action. The invoice keeps coming from AWS, and commitment retirement works as before. Discounts a company negotiated, like any private offers it holds, stay behind unless new terms are arranged with its Anthropic account representative. The channel itself also shifts, from native AWS service billing to AWS Marketplace.